**Server-side fallback: what it does and where it runs**

Server-side fallback has the API retry a refused request on another model and return one response. It's in beta (`server-side-fallback-2026-07-01`) on the Claude API and on Claude Models on Google Cloud (Anthropic managed), and you set it through the `fallbacks` request field, which takes `"default"` or a list of up to three entries. Only a refusal from a safety classifier triggers a fallback. Batch requests can't use the feature, and Microsoft Foundry doesn't offer it.